An evaluation officer has been asked to plan a new study, and his estimate for the design work alone runs to several weeks of staff time. Before he asks for more people, he looks for evidence that another humanitarian group has shortened this stage.

One figure comes from Prosper Global, a global humanitarian organization that piloted Claude. Its customer story on claude.com reports on the organization's monitoring, evaluation, and learning side, known as MEL. There, a research design estimated at roughly 280 person-hours was completed in about 20 with Claude. The officer should read both numbers as approximate: the 280 was an estimate of the effort required, and the result is given as "about 20." The story offers it as one example of how the gains at Prosper Global went beyond the team that handles community feedback.